**How a Claude Code session moves from planning to editing**

You don't have to change permission modes separately to get Claude editing after it has drafted a plan in Claude Code. The switch happens when you pick one of the approve options at the plan approval prompt. Each of those options describes a permission mode, meaning the set of actions Claude can take without asking you first, and the session leaves plan mode for the mode you picked. Editing begins from there, so the approve option you select determines how much Claude asks during the work.